A game developer has two checks that run when his agent is about to finish: a quick one and a slow one that queries a test server. When the server lags, he needs to know whether the quick check's decision still counts.

These are `Stop` hook callbacks in the Claude Agent SDK, and `SubagentStop` callbacks, which run when a subagent finishes, behave the same way. A callback that exceeds its timeout counts as returning no decision. The agent or subagent stops as if that callback had allowed it, while a decision from his other hooks on the event still applies. His quick check keeps its say.

The version matters here. Before Claude Code v2.1.273, a timed-out `Stop` or `SubagentStop` callback counted as a failed hook run, and Claude Code discarded the other hooks' decisions on that event.